**From public or single-cell data to results**

Starting from public GEO/SRA data, the steps are to download it, run an nf-core pipeline (RNA-seq, variant calling or ATAC-seq) and verify what comes out. Starting from single-cell RNA sequencing (scRNA-seq) data, quality control comes first, followed by integration, batch correction and cell type annotation with scvi-tools. These sequences are the Sequencing Pipeline and Single-Cell Analysis workflows of Anthropic's Bio-Research plugin.